Every quarter, a platform lead named Samira has to tell her teams which Claude models they should plan to move away from, and she has been guessing from the model names. The Claude API's beta Models API reports this directly through `GET /v1/models`.

Each model's `lifecycle` field holds its current stage: `active`, `deprecated` or `retired`. The `deprecated_at` field is an RFC 3339 datetime string for the model's most recent deprecation. It is filled in for `deprecated` and `retired` models and stays `null` as long as the model is `active`.

For release dates, Samira reads `created_at`, which is also an RFC 3339 datetime. When the release date is unknown, this field may hold an epoch value, so her report should not present such a value as a real launch day.